**Q: A colleague mentioned a "30-day" retention rule for the Claude Science desktop app. What does it apply to? Is feedback included?**

The 30 days apply to requests that the Claude Science desktop app sends to models Anthropic designates as Covered Models. Anthropic retains those requests for 30 days to support its safety work. Two Anthropic support articles give the details: "Covered Models" and "Data retention practices for Covered Models."

Feedback is treated separately. Submissions that a member chooses to send are kept under their own feedback terms, so check those terms for feedback retention.

The standalone app itself has closed: access ended on December 16, 2026, or January 8, 2027 for Enterprise.